Status 302 or 303 is the right choice for any redirect that follows the permission form in connector sign-up with Claude, a beta feature, because with a 307 the client would receive what the form contained. Check the clock as well: fewer than 30 minutes must have passed since you saved Claude's request. If so, send the browser to that request's `redirect_uri` with Claude's `state` and your authorization code. This step is named "Complete Claude's request".